**Self-check: true or false on the advisor tool nudge**

Background: with the advisor tool (beta, `advisor-tool-2026-03-01` header), an executor model consults an advisor model during a Messages API request. A nudge is a reminder sent to an executor that hasn't called the advisor, placed before the assistant turn numbered `NUDGE_TURN`.

**1. The nudge improves pass rates on any executor.**
False. Anthropic measured a gain of roughly 7 percentage points on Claude Haiku 4.5, no measurable change on Sonnet, and a slight decline on Opus. Opus executors shouldn't be nudged, and a Sonnet nudge needs careful timing.

**2. Two user messages in a row are allowed.**
True. The recommended shape puts the nudge in its own user message after the tool results, not in a sibling block of the same message. On Claude Haiku 4.5 and Sonnet executors, Anthropic found both shapes behaved equivalently, and a separate message keeps reminder and tool output distinct.

**3. An earlier advisor call is always at least as good as a later one.**
False. A nudged call may fire before the executor has read the problem or collected context, displacing a better-timed call. Measure the first call before adding a nudge. An executor that reliably starts calling at turn 4 needs `NUDGE_TURN` above 4.

**4. After a `max_tokens` cutoff, the loop can re-send `messages` ending in the truncated assistant turn.**
False for Claude 4.6 and later models, which reject that as a prefill. Drop the turn and retry with a higher `max_tokens`. Keeping it and following with a new user message is an option only when it contains no `tool_use` block.